**Memory tools and the thinking display setting in Java**

Client support for memory tools reached Java developers on 2026-03-06, and the release that carried it was 2.16.0 of the Anthropic Java SDK. The move of the thinking display setting to general availability was a separate change that came ten days later. It appeared on 2026-03-16, in the SDK release numbered 2.17.0.